**Declaring the computer tool family in one entry**

To declare the entire computer tool family for a request to Claude's beta Messages API (`POST /v1/messages`), a developer adds one object to the `tools` array. That object has no `name`, whereas a single computer tool such as `computer_20251124` is named `"computer"`. This nameless entry is the computer toolset, `BetaComputerToolset20260801`, identified by the type string `"computer_toolset_20260801"`.

```json
{
  "tools": [
    { "type": "computer_toolset_20260801" }
  ]
}
```